Locking a Claude Messages API request to one exact release of your custom Agent Skill takes an identifier from either the List Skill Versions API or the create-version response. That identifier, the version ID, goes in the Skill entry's `version` field. Its type is always string, so JSON and YAML need it quoted even if the value appears to be a number. With the Python SDK, the create call supplies it:

```python
from anthropic.lib import files_from_dir

client = anthropic.Anthropic()

new_version = client.skills.versions.create(
    skill_id="skill_01AbCdEfGhIjKlMnOpQrStUv",
    files=files_from_dir("financial_skill"),
)

container = {
    "skills": [
        {
            "type": "custom",
            "skill_id": "skill_01AbCdEfGhIjKlMnOpQrStUv",
            "version": new_version.id,
        }
    ]
}
```